**Code review: a Claude WIF federation rule for a Kubernetes worker**

A pull request adds a federation rule so that one pod can reach the Claude API through Workload Identity Federation (WIF). A federation rule matches claims in the pod's projected service account token and maps them to an Anthropic service account. The draft used `"subject_prefix": "system:serviceaccount:inference:*"`.

**Comment on the subject.** The trailing `*` turns the value into a prefix match, which accepts any service account in the `inference` namespace. That is appropriate only if all of them should map to one Anthropic service account. Here only `inference-worker` needs access, so the value should be as specific as the workload permits. Suggested version:

```json
{
  "name": "onprem-inference",
  "issuer_id": "fdis_...",
  "match": {
    "subject_prefix": "system:serviceaccount:inference:inference-worker",
    "audience": "https://api.anthropic.com"
  },
  "target": {
    "type": "service_account",
    "service_account_id": "svac_..."
  },
  "workspace_id": "wrkspc_...",
  "oauth_scope": "workspace:developer",
  "token_lifetime_seconds": 3600
}
```

**Comment on the audience.** The `audience` in `match` has to agree with the one set on the projected token, and the projection's lifetime should be what the rule expects. The pod's volume source in this change is:

```yaml
- serviceAccountToken:
    audience: https://api.anthropic.com
    expirationSeconds: 600
    path: token
```

The audiences match. The volume is mounted read-only at `/var/run/secrets/anthropic.com`, where the projection keeps a fresh JWT and rotates it ahead of the 600-second expiry.

**Comment on the environment.** Once the rule exists, copy its `fdrl_...` ID into `ANTHROPIC_FEDERATION_RULE_ID`. The pod also needs `ANTHROPIC_IDENTITY_TOKEN_FILE` set to `/var/run/secrets/anthropic.com/token`, `ANTHROPIC_ORGANIZATION_ID` set to the organization's UUID and `ANTHROPIC_SERVICE_ACCOUNT_ID` set to the `svac_...` value. If a rule spans several workspaces, `ANTHROPIC_WORKSPACE_ID` (`wrkspc_...`) is mandatory as well.